Before Claude goes live in Anthropic's On-Call Kit, its answers have to prove reliable. During that trial, humans keep handling incidents the way they already did and Claude's diagnoses go to a review channel; the kit calls this the shadow period. An earlier check happens in the Validate phase of setup, which needs incidents the drafted playbooks were not built from. For that purpose some past incidents are intentionally withheld from playbook drafting, and each withheld incident is known as a holdout.